**How much of my Claude Fable 5.1 knowledge still applies?**

*I finally memorized the Messages API quirks of Claude Fable 5.1. Do I have to relearn everything for the 5.2 models?*

Much of it transfers. Claude Fable 5.2 and Claude Mythos 5.2 keep these rules from Claude Fable 5.1:

- Adaptive thinking, where the model determines when and how much to think, is always on.
- The effort parameter defaults to `high`.
- Prefilling the assistant message returns a 400 error, and so does forcing a tool call.
- `temperature`, `top_p`, and `top_k` should be omitted.
- Structured outputs aren't available in an organization with customer-managed encryption keys (CMEK).
- 30-day data retention is required.

Some things did change. Both 5.2 models cost less per token, and Claude Fable 5.2 has its own rate limit.